**Q: I'm new to this. We only have one Claude for Government tenant, so how can I prove the proxy really blocks anything before we roll it out?**

Make your own tenant the unlisted one for a short test. Temporarily set the proxy's `Anthropic-Allowed-Tenant-Ids` allowlist to a tenant ID you do not own; any validly formatted ID will do:

```text
Anthropic-Allowed-Tenant-Ids: umb_11111111-1111-4111-8111-111111111111
```

Then sign in to your own Claude for Government tenant from a browser that routes through the proxy. The refusal page titled **This account isn't permitted from this network** should appear. Under the same configuration, a direct API request should come back as HTTP 403 with the error code `tenant_restriction_violation`.